At a lighting-fixture wholesaler, the developer who supports office tooling has a puzzle. Since Claude access was limited to company addresses, Claude in a browser works, but having Claude work across apps in the Office add-ins fails. The proxy logs show that some Claude traffic exits through a second gateway.

The host to look for is `bridge.claudeusercontent.com`. Four features connect through it: Claude in Chrome, Cowork, Remote Tools, and work across apps in the Office add-ins. A Claude Enterprise IP allowlist (beta) compares each covered request's public IP address with the organization's list, so when a proxy sends that host out through a different address from `claude.ai` and `api.anthropic.com`, that address must be listed too.

An owner or primary owner adds the second gateway's public address. Changes can take up to 15 minutes, and longer for open connections, the Office add-ins, and Remote Tools.